A store owner learns that his morning summary job will be retried automatically when it fails. He asks his developer whether a second or third run could alter the store while nobody is watching.

With `run_morning_digest.py`, the scheduled digest script in Anthropic's commerce-agents repository, a repeat run can stage a change but never apply one. Staging means that a change is prepared and waits for approval; applying makes it take effect.

Two things together produce this result. The config that the script builds keeps `require_host_approval` on, and the session starts with nothing approved. Every run begins from that same unapproved state. The owner should still expect that a retry may leave a staged change behind. The repository's scheduled-digest README gives this behavior alongside its advice to let the exit status drive retries.